**An internal authorization server that the tunnel doesn't route to**

Your MCP server is reachable through a Claude Enterprise MCP tunnel, but the OAuth authorization server that it relies on lives inside your network. Alternatively, that authorization server has a source-IP allowlist that shuts Anthropic out. Check the tunnel's routes before asking an Owner to add a connector. If none of them leads to the authorization server, the ordinary steps under **Organization settings > Connectors** are not the ones to use. The procedure that takes their place is setting up OAuth sign-in.